**Same address, new Claude identity: is a login needed?**

An existing customer tries Sign in with Claude (beta) for the first time, and the ID token's email address matches their account. There are two paths. On one, the app adopts the account with no extra login. On the other, the app requires one login to that account as proof that it's theirs. A browser session that's already open doesn't waive this login, and if the person logs in to some other account, the app doesn't link it. The first path applies when the claim `email_verified` is `true`, and the second when it's absent.